**Q: My groups are small, but p came out under 0.05, so sample size isn't a problem, correct?**

That is mistaken, according to the statistical-analysis skill in Anthropic's Data Analyst plugin. It warns that small samples produce unreliable results even with significant p-values. For proportions, its rule of thumb is at least 30 events per group for basic reliability. Detecting small effects, such as a 1% conversion rate change, may need thousands of observations per group. The skill also tells Claude to say so when a sample is small, with wording like this, where X is a placeholder: "With only 200 observations per group, we have limited power to detect effects smaller than X%".